**Inline agents: the moment of definition**

Inline agents in Claude Managed Agents (beta) come into being when work is handed out, not ahead of time, and they are not saved. The author depends on the setting in the `multiagent` block. With `subagents`, the agent that the session runs defines an inline agent as it delegates. With `workflows`, the workflow, a program that runs many agents in the background, defines them and writes each one's system prompt. Both settings are part of the `multiagent_20261001` type, which you can't use on Amazon Bedrock.